An academic institution that wants to find out how Anthropic partners with institutions of its kind has a dedicated group to ask. The route runs through claude.com, where the address https://claude.com/contact-sales/education-plan holds a contact page for the education plan. The people on the other end of that page are Anthropic's Education team.